A reversible, owner-reviewed decision about how a site takes part in Google Search generative AI features is one output listed for a skill in the Claude marketplace. The site's intended participation is also mapped to property-level inclusion evidence, inheritance and risks. That skill, part of the AEO & AI Overview Optimizer plugin from Automations.app, is called `aio-inclusion-control-review`.